**Picking a Google Cloud flavor when legacy code sets `budget_tokens`**

*Procurement asked me to choose between Anthropic managed and Google managed. One of our services still gives Claude Opus 4.6 a fixed thinking budget. Does that tip the decision?*

It doesn't. Claude Models on Google Cloud has the same extended thinking support in both forms. Through the Messages API, each lists Claude Opus 4.5 and Claude Haiku 4.5 as available, and Claude Opus 4.6 and Claude Sonnet 4.6 as deprecated.

Your service is on a deprecated combination whichever you pick, so decide on other grounds and plan the migration separately. The move to adaptive thinking consists of removing the budget, setting the thinking type to `"adaptive"` and picking an effort level. Claude 4.7 and later models reject extended thinking requests with a 400 error.